Marcus, an IT administrator at a regional credit union, has been told that the engineers built a small service that will sit between Claude and their internal tools, and that someone needs to hook it up on the Claude side. He clicks around the admin settings and can't find where.

That service is what Claude Tag calls a gateway. In the admin settings sidebar, under **Claude Tag**, Marcus opens the **Federated agent access** page, also reachable at claude.ai/admin-settings/claude-tag/federated-cloud-access, and uses its **Gateways** section.

His role matters too. Only an organization Owner, or an admin who holds full Claude Tag management permission, can connect a gateway. If Marcus is neither, he needs that permission or has to hand the step to someone who qualifies.